**We've always extracted code blocks from responses into separate files so reviewers could preview them. Still needed for the `/claude-api hillclimb` report?**

Not for three block types, provided you use the full report viewer. When an assistant turn's `content` in a trace holds a fenced `html`, `svg` or `json` block, the viewer automatically adds a "> Render" toggle. Your eval runner writes nothing extra, so a Claude reply with a fenced `json` block can be previewed as recorded.

One exception applies: if that turn also has `attachments`, the viewer suppresses the toggle for fenced blocks in the turn's text. The lite report doesn't render artifacts, so the toggle exists only in the full viewer.